**A TypeScript check on system paths**

Kenji builds a deployment helper with the TypeScript Claude Agent SDK. After watching it try to edit a host configuration file, he wants every attempt on a path under `/etc` refused before it runs.

He writes a hook, a callback of type `HookCallback` that the SDK invokes on an event. For the `PreToolUse` event, which comes before a tool call, he casts the input to `PreToolUseHookInput`, treats `tool_input` as `Record<string, unknown>`, and tests `file_path` with optional chaining:

```typescript
const blockEtcWrites: HookCallback = async (input, toolUseID, { signal }) => {
  const preInput = input as PreToolUseHookInput;
  const toolInput = preInput.tool_input as Record<string, unknown>;
  const filePath = toolInput?.file_path as string;

  if (filePath?.startsWith("/etc")) {
    return {
      systemMessage: "Remember: system directories like /etc are protected.",
      hookSpecificOutput: {
        hookEventName: preInput.hook_event_name,
        permissionDecision: "deny",
        permissionDecisionReason: "Writing to /etc is not allowed"
      }
    };
  }
  return {};
};
```

`"deny"` stops the call, the reason goes to the model, and `systemMessage` goes to the user. The empty object leaves other calls to normal permissions. Kenji registers the callback under `PreToolUse` in his options' `hooks` field.